**Can a static check guarantee cache hits?**

*Thinking of a lint rule that confirms our Claude API prompt caching is healthy. Good enough?*

No. Inspecting code, whether by linter or by reviewer, cannot confirm that the cache is being hit. The usage data is where you verify it, so base the health check on cache reads reported there. That also gives you a signal when something regresses. If cache reads drop and you can find no visible cause, turn to Cache Diagnostics, which shows what changed. Likely suspects are a different model, altered tools, a changed request setting, or an edit to content already sent.